Claude 3.5 Sonnet brought significant improvements when the manga startup Orange migrated its translation work to it, according to Anthropic's case study. Rei Kuroda of Orange said: "It's now faster and cheaper, provides more concise expressions, closer to the style of manga." The model's ability to process images directly also streamlined Orange's workflow by eliminating intermediate processing steps.